**Q: I assumed that bringing your own encryption key was only for developers building on the Claude Platform. We're on an Enterprise plan, so are we out of luck?**

No. The feature you mean is customer-managed encryption keys (CMEK), where Anthropic encrypts certain Claude data with a key that your organization provisions. It is offered in two places: Claude Enterprise plans and the Claude Platform. An Enterprise organization is therefore in scope, just as a Claude Platform organization is.

Pay attention to one condition, though. In both cases CMEK is available to eligible organizations, so being on an Enterprise plan or on the Claude Platform should not be read as a guarantee that your particular organization qualifies.